Organization-wide Access Transparency, which records Anthropic employees' views of a Claude Platform customer's covered content, is enabled in three steps:

1. The customer contacts its Anthropic account representative to request it.
2. Anthropic confirms that the organization meets the eligibility criteria and enables the capability at the organization level, covering all workspaces.
3. `anthropic_access` activities arrive in the existing Compliance API Activity Feed.

The customer cannot turn the feature off in the Claude Console or through the API.